**In-app Workforce Identity sign-in (Claude Desktop on 3P)**

In-app Workforce Identity sign-in lets Claude Desktop on 3P users reach Google Cloud's Agent Platform (formerly Vertex AI) with their corporate identity. It requires no per-device preparation, and users need no `gcloud` CLI, no helper script, and no Google identity. On the Google Cloud side, the administrator creates a workforce pool with an OIDC provider that points at the organization's identity provider (IdP), then grants the pool's principals the **Vertex AI User** role on the project.